"I only want recent trials in people," a dietitian named Gareth says while preparing a talk on vitamin D. His earlier searches buried the useful papers under animal experiments and decades-old reports, and he needs a way to cut the pile down.

The Consensus connector for Claude, which searches academic papers in response to plain-language questions, can narrow its results in four ways. It can restrict them by publication year, by study design, to human studies, or by field of study. Examples of study design include randomized controlled trials, meta-analyses, and systematic reviews. Gareth's request maps onto three of these: a range of recent years, randomized controlled trials as the design, and human studies. For an overview slide, he could narrow the design to meta-analyses or systematic reviews.